After an acquisition, a language-school scheduling startup tries to reuse its new parent company's Google Cloud Storage bucket name when connecting storage to Claude Platform. The developer asks what can go wrong and whether the attempt can be patched in place.

Two failures in customer-owned storage (Enterprise Frontier Safeguards, beta) force a restart. The bucket's name may already be taken. Or **Test setup** in the Claude Console, or the Admin API's activate request, may say that another organization has used this bucket.

Both share one fix. Delete the storage destination, which is Anthropic's record of the bucket (an External Storage in the API). Then create and test the bucket again, with a new bucket name and a new empty folder for Terraform.

The leftovers differ. After a taken name, the first apply's key and roles stay in the project. After the other failure, its bucket, key, and roles stay where they are.